**What a successful `handle_zoom()` call returns**

`handle_zoom()` in the Claude Cookbook's Python zoom tool returns two content blocks when the requested region is valid. The first is text reporting the zoomed coordinates, the size of the image Claude viewed, the crop's size in the original and the magnified size. The second is an image block holding the enlarged crop as base64 JPEG data, encoded by the helper `pil_to_base64()`.

```python
return [
    {
        "type": "text",
        "text": (
            f"Zoomed into ({x1},{y1})-({x2},{y2}) of the image you see at "
            f"{view_w}x{view_h}px: a {cropped.width}x{cropped.height}px region "
            f"of the original, returned magnified to {zoomed.width}x{zoomed.height}px."
        ),
    },
    {
        "type": "image",
        "source": {
            "type": "base64",
            "media_type": "image/jpeg",
            "data": pil_to_base64(zoomed, "JPEG"),
        },
    },
]
```